`bash` and `web_fetch` are session tools in Claude Managed Agents (beta), and they give the instructions in a repository skill real reach. A repository skill is one that the platform discovers in the `.claude/skills` directory of a mounted GitHub repository and loads at session start without a review step. Since anyone who can commit to the repository can add or change such a skill, review `.claude/skills` before you mount any repository that accepts outside contributions.